More than 5,000 firms, written as "5,000+", is the number that one Claude-powered product for financial advisors gives for the firms that trust it. The figure is the vendor's own claim. That product is Zocks, an AI assistant for advisors, which appears on the Claude Marketplace as an "AI Platform for Financial Services."